A consultant named Aisha sets up customer databases for property-management clients. Her clients rarely use the default layout; they add their own fields, their own sales steps and their own kinds of records. She wonders whether Claude's connection to HubSpot has anything aimed at that structure.

It does. The HubSpot integration for Claude in the Claude marketplace includes six tools, or named functions, for schema and properties. Schema refers to how the data is structured, and properties are the fields on a record. Three tools are named for discovering, getting and searching: `discover_hubspot_schema`, `get_properties` and `search_properties`. The other three are named for managing custom elements: `manage_custom_properties`, `manage_custom_pipelines` and `manage_custom_object_types`. Aisha can get the integration through the "Add to Claude" link on its listing.